**Months after setup, a teammate wants to add one small statement to the KMS key policy on our EFS bucket. Harmless?**

Don't make that edit. Once the Amazon S3 bucket and IAM roles for Enterprise Frontier Safeguards (EFS, in beta) customer-owned storage exist, four things have to stay as they are: the bucket, its bucket policy, the policy on its KMS key, and the roles. Anthropic runs checks on the setup, and those checks fail when they find a change.

A single exception exists: you can set `ReviewExpiryDays`. An added key policy statement, however small, counts as another change, and so would an edit to a role or to the bucket policy.